**A `400` error when asking for rubric grading on your own server**

Having a grader check work against a rubric is covered by the hosted Define outcomes guide, but that capability is unavailable when Claude Managed Agents runs on a self-hosted server. An application moved over from the hosted service should state its task as an ordinary message, an event whose type is `user.message`. If it keeps sending the outcomes event, the request receives a `400` error. The event that triggers this error is `user.define_outcome`.